# Worked Example: Mapping Job Data with the custom-connector Skill

Suppose a plant using Anthropic's Claude for Manufacturing plugin wants closed-job data from a newly reached ERP. Step 9 of the `custom-connector` skill has Claude map each needed field onto the consolidated dataset schema, the shared shape that the plugin's other skills read.

**Closed-job cost.** This field has a home: the actual-cost columns of `production_work_orders`. Its mapping row keeps its evidence, namely the source field, the original value and unit, the proposed destination, the transform, the status, the owner role who confirms it, and the open question. The status starts as *proposed*.

**A routing standard in pieces per hour.** Rate-based standards are reviewed, never dropped or forced. An illustrative rate of 40 pieces per hour becomes 1.5 minutes per piece through a stated transform, and the original figure stays beside the result. Cost elements such as material burden, lower-level assembly costs rolled into a parent, and units get the same review.

**Labour hours.** Before these are offered to the `quote-build` skill as actuals, Claude must establish whether they are measured (clock-in, MES) or posted standards backflushed on completion, and which system is the source of record. While that is open, they are mapped as follows:

| Field | Value |
|---|---|
| `actuals_confidence` | low |
| `confidence_reason` | "hours basis unconfirmed: measured or backflushed not known" |

**A field the schema cannot hold.** Here the skill tells Claude to say so and stop. Either the dataset contract gains the field with a version bump or the field stays out. It is listed as unmapped with the reason, and Claude never claims "no downstream skill changes" for a field that no skill can read.